**Q: New to this. My Claude Code mod counts tool calls and reports them with `/tally`. What does a minimal test look like, and will it really run commands on my machine?**

Nothing real runs. This TypeScript test registers a stub (a hook that answers in Claude Code's place), fires two tool calls, and checks the reply:

```typescript
import { expect, test } from 'claude-code/testing'

test('/tally reports the tool calls the mod has seen', async ($, on) => {
  on('tool.call', () => ({ result: 'ok' }))

  await $.tool.call({ tool: 'Bash', command: 'ls' })
  await $.tool.call({ tool: 'Read', file_path: 'README.md' })

  const answer = await $.command.run({ command: 'tally', args: '' })
  expect(answer.text).toBe('Claude has made 2 tool calls since this mod loaded')
})
```

Each `$.tool.call` passes through your mod's `tool.call` hook and then reaches the stub, so `ls` never executes and `README.md` is never read. The `answer` variable holds the object that your `command.run` hook returned. Run the test with `claude plugin test`.